# Troubleshooting: errors from Remove Plugin Installation Setting

This entry covers failures of `DELETE /v1/organizations/plugins/{plugin_id}/installation_settings/{target}`, the Claude Plugins API call (Claude Enterprise organizations only) that removes a Plugin's own installation setting for the organization or for one RBAC Group.

**404 on the first attempt.** Check two causes. The target may have no setting of its own to remove. A Plugin that already inherits its marketplace's default, for instance, has no `organization` setting, so deleting that target returns 404. The other cause is ownership: the endpoint handles organization-owned Plugins, and a Plugin owned by a member returns 404.

**503 with `x-should-retry: true`.** A removal is one of the Plugin's installation-setting writes, and those writes are meant to be sent one at a time. When several reach the server together for the same Plugin, it works through them in sequence and can answer some with this 503 instead of applying them. Pause for a second or two, then send the same removal again. If this recurs, look for another job writing installation settings for that Plugin at the same moment.

**404 on the repeat after a 503.** The setting is already gone, and there is nothing more to send.

**403 with `sandbox_egress_restricted`.** This is the error code specific to the endpoint. It appears in the response body as the value of `error.details.error_code`, so read that field when a 403 comes back.

**Anything else.** The general HTTP errors that any Claude API method can return apply here as well.